A short brief is the starting input for planning a complete Microsoft Advertising (Bing Ads) Search campaign with one Claude marketplace plugin. From that brief come a conversion goal, a budget and bid strategy, locations and location intent, networks, and themed ad groups. The plugin is Microsoft Ads Skills by PaidSync.ai, and the skill that produces this plan is `microsoft-campaign-build`.